**Seven skills for notification work in Claude**

Seven notification tasks each have a matching skill in one Claude plugin. Connecting a coding agent is handled by knock-setup, command-line work by knock-cli, and in-app UI by knock-in-app-ui. For moving from existing messaging infrastructure there is knock-migrate-to-knock, and for scanning a codebase for messaging opportunities there is knock-lifecycle-opportunities. Guidelines for effective notification systems come from knock-notification-best-practices, while cross-channel messaging design belongs to knock-product-messaging-strategy. All seven ship in the Knock plugin, listed in the marketplace on claude.com.